**Questions about the 1M token context window in Claude Sonnet 4 (August 2025)**

*What is it, and when did it arrive?*
The context window is the amount of text, measured in tokens, that a model can work with in a request. Beta support for a window of 1M tokens in Claude Sonnet 4 launched on August 12, 2025.

*Which platforms had it at launch?*
The Claude API and Amazon Bedrock had it on day one. Vertex AI followed two weeks later, on August 26, 2025.

*Did its rate limits change?*
Yes. On August 26, 2025, Anthropic increased the rate limits on the 1M token context window for Claude Sonnet 4 on the Claude API.

*Is that the same as the July increase?*
No, these are separate changes. On July 17, 2025, Claude Sonnet 4 rate limits on the Claude API went up, and Claude Opus 4 limits rose a week later, on July 24. Accounts with usage tier 1–4 rate limits got those July increases at once, with no action required.

*Does the 1-hour prompt cache need a beta header too?*
It does not. One day after the 1M window entered beta, on August 13, 2025, the 1-hour cache duration for prompt caching dropped its beta header requirement.

*Can a sudden jump in traffic still cause errors?*
It can. The Claude API has acceleration limits, and since August 11, 2025, a sharp rise in usage might return 429 (`rate_limit_error`), where comparable cases earlier returned 529 (`overloaded_error`).